A data engineer at a logistics firm has been pasting shell output into a chat window, copying the reply back into her terminal, and repeating that loop twenty times a day. She wants her own program to hand Claude a task and let it work through the steps unattended.

The Claude Agent SDK is built for this. It lets developers programmatically build autonomous AI agents with Claude's capabilities. When her program starts an agent, the SDK spawns a Claude Code CLI process as a subprocess, meaning a child process launched by her application. The SDK and that subprocess communicate over stdin and stdout, and the tasks are executed autonomously through this channel. In TypeScript she starts the agent with `query()`:

```typescript
import { query } from '@anthropic-ai/claude-agent-sdk';

const q = query({
  prompt: 'Summarize the files in this directory',
  options: { cwd: 'agent' }
});

for await (const message of q) {
  // Process messages
}
```

The `agent` directory must exist beforehand.